Tired of one-off requests from the sales team, an analyst named Wen proposes a quick fix: connect an AI model to the company's warehouse and let it answer whatever people ask. Her manager wonders what could go wrong.

Anthropic addresses this setup in "How Anthropic enables self-service data analytics with Claude" (June 3, 2026). The authors agree that large language models offer an additional path to self-service analytics, one that avoids the problems of wide denormalized tables and ringfenced environments. They also warn that pointing Claude at a warehouse and letting the agents execute can create a false sense of precision. Their reason is that the setup separates stakeholders from the infrastructure, documentation and expertise that previously steered them toward carefully curated datasets. As they describe it, early elation at escaping ad-hoc requests turns into dread once a team realizes this.